Reporting a defect is open to outside developers during the beta, while sending in a code change is not. That is the contribution policy for the Swift package that runs Claude inside Apple's Foundation Models framework. A watchOS 27 (beta) developer who runs into a problem with tool calling, for example, can file it as a GitHub issue on `anthropics/ClaudeForFoundationModels`. A pull request from that same developer would not be accepted while Claude for Foundation Models remains in its beta period.